How would a tariff scenario affect a supply chain, and how do network strategies compare across sourcing, manufacturing, distribution and nearshoring scenarios? Questions of this kind, along with what-if analysis on network design and sourcing models, are among the capabilities claimed by Optilogic, a supply chain design platform, in its listing on the Claude Marketplace.